**Retrying after a missing repository grant**

Asking about a GitHub repository from a Slack channel that was never granted it produces a specific response: Claude Tag says the repository isn't configured. The fix has two parts. First, an admin verifies GitHub access and changes the grant. Second, the person asking starts a new thread instead of continuing the old one, and puts the repository's name in the opening message.